A data engineer has years of past queue statistics from an older call center system. He needs to load them into Zoom and afterwards look up the details of that load.

The Imports tag of the Zoom Workforce Management API covers both steps, according to the Zoom plugin's reference in Anthropic's knowledge-work-plugins repository:

```
POST /workforce-management/imports/historical-queue-metrics
GET /workforce-management/imports/{importId}/historical-queue-metrics
```

The POST call uploads historical queue metrics, and its operation ID (the call's identifier in Zoom's API description) is `Uploadhistoricalqueuemetrics`. The GET call retrieves the metadata of such an import, with the import identified by `importId` in the middle of the path.

When he searches for the second operation, spelling matters. The reference gives its operation ID as `Viewhistoricalqueuemetricimoprtmeta`, with the letters "imoprt" in that order.